**The `budget` field of a Managed Agents deployment**

`budget`, on a Claude Managed Agents (beta) deployment, is an object with `type: "limit"` and a `max_list_cost` that pairs an amount with a currency:

```json
{"type": "limit", "max_list_cost": {"amount": "2500", "currency": "USD"}}
```

The `amount` is a string, and its unit is cents. The value `"2500"` above therefore means $25, not $2,500.